# Code review: the monthly REVIEW.md tune-up

A tech lead tunes Claude's pull request (PR) review setup once a month. This month's edit touches `REVIEW.md`, the policy file at the repo root that Claude's reviews follow. It already had a "Passes" section, which runs Bugs, Security and Compliance passes and tags each finding with its pass. The edit adds three sections:

```markdown
## What Important means here
Reserve Important for findings that would break behavior, leak data
or breach a policy. Style and naming are nits.
## Cap the nits
Report at most five nits per review; summarize the rest as a count.
## Do not report
Generated files under src/gen/ and anything CI already enforces.
```

**On severity:** The definition is clear. Important is kept for broken behavior, leaked data or a breached policy, while style and naming fall to Nit.

**On the cap:** Limiting Nit volume in this file is part of the monthly job. Five nits are shown at most, and the remainder is still reported as a count.

**On exclusions:** Generated paths and checks that CI already enforces belong outside the review, and this section puts them there.

**Still to do:** The file edit is half of the tuning. The tech lead also rates findings so that the reviewer improves.

**How to tell whether the setup is working:** Two leading indicators come from data stored directly on Git: time to first review, expected to fall to minutes, and the share of review comments resolved with no human touching the branch. The lagging indicator sets defects and vulnerabilities caught before merge against those that reached production, drawn from the PR history and the incident tracker.